Gustavo runs a hobby weather-station project on a spare computer that holds nothing else. He sends Claude Code requests by chat overnight, and each morning he finds the work stopped at an approval question he wasn't awake to answer.

His messages arrive through a channel, an MCP server that pushes events into a running Claude Code session. Channels are in research preview. A permission prompt pauses the session until he answers, and for unattended use the `--dangerously-skip-permissions` flag bypasses most of those prompts:

```bash
claude --channels plugin:telegram@claude-plugins-official --dangerously-skip-permissions
```

Two cautions come with it. The flag should be used only in environments he trusts, so he has to make that judgment about the spare computer first. It also doesn't bypass everything, because the actions that no permission mode auto-approves still apply. Events arrive only while the session is open, so he keeps it in a persistent terminal or background process.